**My deck is full of photos and a couple of videos. Anything I should do before asking Claude for M365 for a big overhaul in PowerPoint?**

Compress the pictures and media first, since large ones make a presentation larger. Before you compress anything, save a copy of the presentation: deleting cropped picture areas and discarding editing data cannot be undone.

For pictures, go to Picture Format, Compress Pictures and clear the "Apply only to this picture" option. For audio and video, use File, Info, Compress Media, which is in PowerPoint on Windows. Once the file is lighter, ask Claude for M365 for the changes, a few slides at a time.